**Annotated pseudocode: choosing the key for a Sign in with Claude ID token**

Some apps that use Sign in with Claude (beta) have no library that picks the signing key for them. Such an app verifies the ID token's signature itself. The helper names below are placeholders for the app's own code.

```text
keys = fetch(discovery_document.jwks_uri)              # A

if header.alg not in allowed_algorithms: reject        # B

key = find(keys, kid = header.kid, alg = header.alg)   # C
if no key:
    keys = fetch(discovery_document.jwks_uri)          # D
    key = find(keys, kid = header.kid, alg = header.alg)
if no key: reject                                      # E

verify_signature(token, key)                           # F
```

**A.** The keys are published at the `jwks_uri` listed in the discovery document.

**B.** `alg` is the header field that names the signing algorithm. `allowed_algorithms` holds the **ID token signing algorithm** shown on the app's **Settings** tab in the Claude Console, and any other value is refused. The one exception is an algorithm switch, during which the list holds both ES256 and RS256.

**C.** `kid` is the header field that names the signing key. A candidate qualifies only when its `kid` and its `alg` both equal the header's values.

**D.** The keys rotate, so a miss may mean that the fetched set is out of date. The code fetches the set again before deciding.

**E.** A token that matches nothing in the fresh set is rejected.

**F.** The cryptographic check is delegated to a cryptography library for the app's language.